The developers at a robotics lab rely on a plugin they installed themselves, one that used to approve commands the lab's settings deny. On the lab's managed machines its approvals no longer count, and the administrator has decided to let them count again.

The hold comes from `sec-default`, a mod built into Claude Code (a mod is a plugin whose behaviour lives in a hooks module). Where it is seated, a plugin a person installs cannot loosen a verdict on `tool.check`, the permission check event, apart from one exception called the plain prompt. The administrator lifts this in managed settings:

```json
{
  "pluginConfigs": {
    "cc-plugin-sec-default@builtin": {
      "options": { "allowModsToOverrideDenyRules": true }
    }
  }
}
```

A person's plugins may then answer over a settings deny rule, as they could before `sec-default` held deny rules. The option is not narrow: it also lets them answer over every other deny and every ask, because this one option covers all that holds there.